**Server selection in the MCP Inspector CLI**

The MCP Inspector CLI client accepts its Model Context Protocol server in three forms: a positional command for stdio, where everything positional is the command to spawn; a `--server-url` for HTTP or SSE; or a named server out of a catalog or config file.

```bash
# stdio: everything positional is the command to spawn
mcp-inspector --cli node build/index.js --method tools/list

# HTTP
mcp-inspector --cli https://api.example.com/mcp --transport http --method tools/list

# From a file
mcp-inspector --cli --config ./mcp.json --server myserver --method tools/list
```